**Q: MCP Python SDK, version 1. I have a function. How do I turn it into a tool, and where do I register it?**

Place the `@mcp.tool(name="...", description="...")` decorator directly above the function. There is no separate registration step, because the decorator registers the tool automatically. Here `mcp` is your server object, and `docs` is an in-memory dictionary that maps document IDs to their content:

```python
from mcp.server.fastmcp import FastMCP
from pydantic import Field

mcp = FastMCP("DocumentMCP", log_level="ERROR")

@mcp.tool(
    name="read_doc_contents",
    description="Read the contents of a document and return it as a string."
)
def read_document(
    doc_id: str = Field(description="Id of the document to read")
):
    if doc_id not in docs:
        raise ValueError(f"Doc with id {doc_id} not found")

    return docs[doc_id]
```

This code needs version 1 (`"mcp[cli]<2"`), since version 2 renamed `FastMCP` to `MCPServer`.